**A briefly kept fingerprint and a qualified ZDR rating**

Hashes and token-count estimates, bundled as a fingerprint, are held for a short time when a Claude API feature needs to check one request against the following one. The prompts and outputs themselves are not stored. Because that artifact exists, eligibility for Legacy zero data retention and Enterprise Frontier Safeguards ZDR (beta) is listed as "Yes (qualified)" instead of a plain "Yes", and HIPAA eligibility is "No". The feature is cache diagnostics: `/v1/messages` with `diagnostics`.